A user who asks for a competitor's ads should not be left at a dead end just because the brand is absent from QuickDesign's Spy Brands library. The route out has three stages: get the user's agreement through an `AskUserQuestion` prompt, locate the brand's Facebook page (homepage scrape first, web search second, a question to the user last), and register it:

```bash
quickdesign spy add <fb-input>
```

These stages come from a reference rule in the QuickDesign skill for Claude, published in the claude-plugins-community repository, which applies when `quickdesign spy brands --search "<X>"` finds zero results.